A `compaction` block that gains `citations: null` and `text: null` is rejected by the Claude API. In Python, these extra fields appear when an application calls `client.messages`, converts the summary block from on-demand compaction (beta `compact-2026-09-04`) by hand, and uses `model_dump()` with no arguments. Either of the calls below serializes it safely, where `block` is the returned compaction block. The recommended route for this feature is to make the calls through `client.beta.messages`.

```python
block.to_dict()
block.model_dump(exclude_none=True)
```